**"Build scoped": Step 7 of `custom-connector`**

"Build scoped" is the seventh step of the `custom-connector` skill in Anthropic's Claude for Manufacturing plugin. It tells Claude to build a connector only for the entities defined earlier in Step 2, where the customer's need is scoped, and for nothing beyond them. The skill's reasoning is that a narrow connector has three advantages: it is easier to secure, easier to reason about, and far less likely to break on a vendor update.